**Q: When a Claude Code mod calls a tool itself, does it go through permission prompts or the auto mode classifier?**

It may not. A mod, meaning a plugin that runs code inside Claude Code, can make tool calls of its own, such as `$.tool.call` and `$.mcp.call`. Those calls can skip permission rules, permission prompts, a hook's `ask`, and the auto mode classifier, so none of these is a dependable limit on what a mod invokes. To restrict a user's mod, either keep it from loading by setting `allowManagedModsOnly` in managed settings, or handle its calls in a policy mod that your organization installs to watch or refuse what other mods do.